Building a code-review bot on the Agent SDK, Kwame left the system prompt unset and expected Claude to know which branch it was on. It began each session with no branch name or commit history, and setting `includeGitInstructions` to `true` changed nothing.

What he misses is Claude Code's git status snapshot: the current branch, main branch, git `user.name`, `git status` output and recent commits, read when a conversation starts. In the Agent SDK, three setups start a session without it even when the key is `true`. One is a custom system prompt, another is a custom main-thread agent, and the third is no system prompt at all, in which case the SDK falls back to its minimal default. Kwame has hit the third.

To keep the snapshot outside bare mode, he uses the `claude_code` preset and does not set a custom `agent`.